**Why editing a task budget affects prompt caching**

Prompt caching lowers cost and latency by reusing a stored prompt prefix when a later request matches it. Task budgets, a beta feature used through the Messages API with a supported model such as Claude Opus 5.6 and the `task-budgets-2026-03-13` beta header, interact with that matching. A task budget is an advisory token allowance for a full agentic loop, and its value is part of the rendered prompt. Three situations follow.

**The server's countdown.** On each request the server injects a marker showing how many tokens are left. This marker does not match across requests. The client does not need to maintain it.

**A client-side countdown.** Some clients lower `task_budget.remaining` on every follow-up request. Each new value invalidates any cache prefix that contains it. The approach that preserves caching is to choose the budget on the initial request, leave it unchanged, and let the model regulate itself against the server's marker. `remaining` is meant for clients that compact or rewrite the message history themselves, and its value changes only when the history is replaced.

**A deliberate change.** A budget can be revised partway through a task, for instance when the user widens the job. The next request carries a new `task_budget` in the top-level `output_config`:

```python
output_config = {
    "effort": "high",
    "task_budget": {"type": "tokens", "total": 128000},
}
```

This Python dictionary might replace an earlier one whose `total` was 64000. Java and PHP spell the fields `taskBudget` and `outputConfig`, while C# and Go use `TaskBudget` and `OutputConfig`. The change has a cost: cache entries created under the old value no longer match the new one.